**Q: I assumed `sshTransport` always decides which SSH client Claude Desktop uses. One bare Windows machine ignores it. Is that expected?**

Yes, in one situation. Claude Desktop uses its built-in SSH client whatever `sshTransport` says when a Windows device has all three of these conditions:

- no `sshClientPath` setting naming an SSH program,
- no usable OpenSSH client,
- no `ssh-keygen.exe` on the user's `PATH`.

The built-in client needs `ssh-keygen` to check host keys. On such a device, Claude Desktop 6.6395.0 or later runs the `ssh-keygen.exe` that Git for Windows installs in `Program Files\Git\usr\bin`, if there is one. That fallback depends on both the app version and the file being at that location.